Setting `max_retries` to `0` on the Claude SDK client that uploads plugins turns off automatic retries, so each call to the Claude Plugins API sends exactly one request. Some languages spell the option differently:

| Language | Setting |
| --- | --- |
| TypeScript, PHP | `maxRetries` |
| Java | `.maxRetries()` |
| C# | `MaxRetries` |
| Go | `option.WithMaxRetries()` |

Left at its default, the client can send the same upload up to three times within one call.